Junior analysts at Lena's firm want feedback before they present to senior executives, but those executives have little time to review drafts. Lena, who heads the analytics practice, asks how another company stretched its leaders' coaching further.

Quantium's answer, reported in Anthropic's case study on its use of Claude, was to create digital twins of its leadership team. These are AI twins of Quantium's leaders, built to scale coaching capability throughout the organization. Team members get feedback from the twins before they present work to executives, and the case study describes that feedback as consistent and high-quality. The arrangement serves both sides: staff improve their work ahead of the presentation, and senior leaders extend their coaching to more people.